**Where do project IDs for a filter come from?**

*First week with the Usage and Cost Analytics API. I want to drill into a single project, but I have no idea what its ID is.*

Run a report with one row per project first, using this beta grouping (header `analytics-usage-cost-2026-08-24`):

```
group_by[]=claude_project_id
```

Each row carries a `claude_project_id` field (`claudeProjectId` in Java, `claudeProjectID` in PHP, `ClaudeProjectID` in C# and Go). Copy the one you need into a project filter, which keeps only the projects that you name:

```
claude_project_ids[]=claude_proj_...
```

Upgraded projects need extra care. When you filter for one, add a separate `claude_project_ids[]` entry for each of its IDs.